**Tool reference for the Blaze SQL plugin**

Blaze SQL (BlazeSQL) is a Claude marketplace plugin whose listing says it lets Claude query a database or warehouse. The listing names twelve tools. The groups below are an arrangement by the subject that appears in each tool's name.

*Schemas and tables (four tools)*
- `list_schemas`
- `list_tables`
- `describe_tables`
- `suggest_schema_context_update`

*SQL and its results (two tools)*
- `execute_sql`
- `graph_sql_result`

*Dashboards (three tools)*
- `list_dashboards`
- `search_dashboards`
- `read_dashboard`

*Saved queries (three tools)*
- `list_saved_queries`
- `search_saved_queries`
- `read_saved_query`

Dashboards and saved queries follow the same naming pattern, since each has one tool that begins with `list_`, one with `search_` and one with `read_`. The two `read_` names are singular, while the `list_` and `search_` names are plural.

These tools sit beside broader claims in the listing's prose. BlazeSQL is described there as a comprehensive Business Intelligence layer. Its stated capabilities include dashboards and visualization, predictive analytics, advanced statistical analysis, scheduled reports, and custom reports delivered as PDF or interactive HTML.

The listing further claims that BlazeSQL makes Claude an enterprise-ready AI Data Analyst, offering reliable self-service across a whole company. It attributes that result to three features: context management, observability and comprehensive access controls.